# Mouse, keyboard and clipboard in Claude Code: a short walkthrough

Consider a developer on Linux who uses Claude Code 2.1.163 in fullscreen mode and wants to move an answer into a markdown document.

She types `/` and clicks `/btw` in the autocomplete menu. The command appears in her prompt and does not run yet. This behavior dates from Claude Code 2.1.162 (June 3, 2026), which changed a click on a slash command from running it immediately to filling it into the prompt. Pressing Enter runs it.

When the answer appears, she presses `c`. Claude Code 2.1.163 (June 4, 2026) added this "c to copy" shortcut to `/btw`. It copied the answer as raw markdown to the clipboard, which preserved the formatting when the text was pasted into another place.

Later she copies other text in fullscreen mode and pastes it into a second terminal with a middle click. Claude Code 2.1.161 (June 2, 2026) made that possible by having fullscreen mode copy to both the clipboard and the PRIMARY selection, the selection that middle-click paste draws on. On Linux, that release used `wl-copy`, `xclip` or `xsel` for clipboard access when they were available.

| Action | Introduced in |
|---|---|
| A fullscreen copy also reaches the PRIMARY selection | 2.1.161 |
| A click fills in a slash command and Enter runs it | 2.1.162 |
| `c` copies a `/btw` answer as raw markdown | 2.1.163 |